Visiting claude.ai (https://claude.ai) is how a person chats with Claude, Anthropic's family of large language models. It serves users who want to experience the AI firsthand. Developers looking to integrate Claude into their own applications have other starting points, such as the Quickstart for a first Claude API call and the Claude Console for crafting and testing prompts.